A measured gain is the condition for moving a route to Claude's top level of token spend. The reason is cost: on Claude Opus 5.5, Anthropic's example prompt about splitting a monolith consumed roughly five to ten times as many output tokens at the top level as at `xhigh`, the step beneath it. That top level is `max`, set in the Python SDK with `output_config={"effort": "max"}` on Claude models that support it. Testing with real requests and reading the answers shows whether the gain exists.